Two snippets, two dates: a developer of a home-brewing calculator wants Claude to run scripts for batch scaling, and finds Go examples that name the tool differently. He also prefers to keep the app off beta calls.

Both names are real. The Anthropic Go SDK ships more than one version of the code execution tool param, among them `CodeExecutionTool20260120Param` and `CodeExecutionTool20260521Param`; the suffix identifies the version. Code execution is server-executed, so the app runs no scripts itself.

`CodeExecutionTool20260521Param` meets his preference. It is non-beta, is sent on `client.Messages.New` inside a `ToolUnionParam` with the matching `Of*` field, and returns `BashCodeExecutionToolResultBlock`. His response handler switches on that type and checks `Content.Type` first. If another tool in the request lists code execution in its `AllowedCallers`, output can come back as a `CodeExecutionToolResultBlock` instead.